A tutoring marketplace hooked Claude up to its session calendar back when the capability was new, and the root certificate is now nearing its end. Before choosing a replacement procedure, the developer asks an Owner to open the tunnel's page under **Organization settings > Tunnels** in claude.ai and describe it. The goal is to learn whether this MCP tunnel dates from the research preview.

Any one of three signs marks a research preview tunnel: the page shows a **Beta** badge, it shows **Beta token**, or it has no **Connect tokens** section. The marketplace's page shows the badge. For such a tunnel, the guidance titled "Upgrading from research preview" is read first, ahead of any of the Claude Enterprise procedures for replacing the certificate authority (CA).